Personal Finance, Claude's beta on Pro, Max and Ultra plans in the US, can show missing transactions for a few reasons. A newly linked bank may need a few minutes to sync. A bank may be asking for a new sign-in, in which case you select "Sign in again." If a day has passed since linking and nothing has loaded, either wait for the bank or link it again, choosing "Switch to the new link" if Claude asks; that option replaces the old sign-in with the new one.